**My understanding is that the supplier-quote-request skill in Claude for Manufacturing calculates its bid comparison in code and doesn't fill gaps with zeros. Is that correct?**

Yes on both counts. In Step 12 the skill builds one table per quantity break, and the tables are computed by code over the supplier bid records. Each table covers unit and extended price, tooling, MOQ (minimum order quantity), lead time, clauses, exceptions and validity, plus a Source column that names the file each bid came from. A figures block accompanies the comparison. Where a supplier left a value out, such as a tooling price, the table shows *not stated*; a missing value is never entered as zero.